**I always assumed tunnel agents need a direct line to the internet. Would the MCP tunnel containers for Claude Enterprise work behind our HTTP proxy?**

Yes, an HTTP forward proxy is a supported way for the Claude Enterprise MCP tunnel stack to reach Anthropic. A forward proxy relays outbound traffic on behalf of machines in your network. The stack still depends on outbound connections, so that path has to let them through.

Don't confuse your forward proxy with `mcp-proxy`, which is part of the stack itself. `mcp-proxy` matches the hostname of each request to a route that points at an MCP server's internal URL. Your forward proxy sits on the way out, between the stack and Anthropic.